**Q: Is there one master switch that stops apps launching Claude Code from granting extra access? I set the permission lock and figured I was done.**

There is no single switch. Each lock works independently, so enabling one leaves the others unrestricted. To get parent settings (those a host app passes at launch) as near to restriction-only as Claude Code's filter supports, set all five:

- `allowManagedPermissionRulesOnly`
- `allowManagedMcpServersOnly`
- `allowManagedHooksOnly`
- `sandbox.network.allowManagedDomainsOnly`
- `sandbox.filesystem.allowManagedReadPathsOnly`

Add them, together with the allowlists they govern, to the same managed settings sources that carry the `parentSettingsBehavior: "merge"` opt-in. Some parent-supplied keys, such as `strictPluginOnlyCustomization`, still pass even with all five set.